After a failed attempt to link a Claude workspace to a Google Cloud Storage bucket, the developer of a parking-finder assistant wonders whether the workspace is now half-configured and needs cleanup.

For an Admin API attach under Enterprise Frontier Safeguards (EFS, in beta), the cause is in `error.details.error_code`. A request that fails with one of the documented codes changes nothing, unless its `message` lists changes that were saved. Two of those codes concern the bucket's record, called External Storage:

- `storage_not_attachable`: the bucket isn't activated, or `external_storage_id` doesn't name External Storage in your organization. Activate the bucket or correct the ID, then resend. If the `message` gives another reason, contact your Anthropic account team.
- `storage_profile_mismatch`: the bucket and the workspace must have the same user profile, or both must have none. Follow the `message`.